Raj leads a design team at a publishing house. The company gave @Claude a skill and a paragraph of standing guidance for everyone, and Raj would like both switched off in his team's Slack channel. He opens the channel's own settings looking for a way to cancel them. According to the config-guide skill in Anthropic's claude-tag-troubleshoot plugin, that cannot be done from there. His channel's settings are a channel agent scope, a child overlay beneath the workspace agent scope and the org-level agent. A child agent scope cannot remove a skill, plugin or instruction that a parent provides. Skills and plugins combine as a union, and custom instructions are concatenated, with the channel's text appended after its parents'. Both operations only add, so Raj's channel scope can contribute more but cannot take the company's items away.